**Product descriptions in our shop's listing field must fit a fixed character count, and Claude Opus 5.6 overshoots slightly. Is there wording that helps?**

There is, but use it only for a strict limit. Add it to your system prompt:

```text
When you're given a maximum word or character count, by the user or in these instructions, aim for about 70% of it, because your replies come out longer than you estimate. When you edit the user's own text or write a piece for a form or application, stay just under the limit instead. A limit given with one request covers only that reply, and one set for the whole conversation holds for later replies until the user asks for something longer. Go over a limit rather than leave out safety information.
```

With this text, nearly all Claude Opus 5.6 replies stayed within the limit in Anthropic's testing, and most landed about 20 percent under it. The model can still exceed the limit when it needs room for safety information.